**Q: Our researchers reached the cluster over SSH from the old Claude Science app. I thought I'd have to enable Remote Control for that to keep working in Claude, and I'd rather not. Is it required?**

It isn't. **Remote Control** and **SSH** are separate settings, so you can leave Remote Control off and still allow SSH. Where SSH is available, your organization's **SSH** setting from the standalone Claude Science app carries over to Claude. The individual connections don't come with it, so members have to connect each machine again.

One more check applies if your organization uses custom roles and had the standalone app turned on: turn on **Connect to SSH hosts** for every role that needs SSH, including roles that didn't have the app.